**Request higher limits** is the control to use, if it appears, when an organization on Claude Models on Google Cloud (Anthropic managed) or Claude Platform on AWS needs Message Batches API limits above the Scale tier. It's on the Rate limits page in the Claude Console (`platform.claude.com/spending/rate-limits`). Otherwise, the general route to such Custom tier limits is to contact sales through that same page.